**Contact support from inside Claude Console?**

Working with the Claude API, already logged in. Where's the button?

In your Claude Console account, click your initials in the lower left corner. From there, select "Get help." That two-step path lets Claude API users contact Anthropic's Support team starting from the Console, so you don't need to go hunting elsewhere first. The entry point is your initials, which is the detail to look for if no support link stands out on the page. Should you prefer starting from the Claude Help Center, the message icon in its bottom right also reaches the Support team.